After pointing a Helm install of a Claude Enterprise MCP tunnel at a new connect token Secret, confirm that no pod still reads the old one. The output must contain the new name alone; any other name means you should not continue yet. The check selects the gateway pods and reads the `secretKeyRef` name behind `TUNNEL_TOKEN`:

```bash
kubectl -n mcp-tunnel get pods -l app.kubernetes.io/instance=mcp-tunnel,app.kubernetes.io/component=gateway \
  -o jsonpath='{..env[?(@.name=="TUNNEL_TOKEN")].valueFrom.secretKeyRef.name}'
```

Use your own install name where `mcp-tunnel` appears if it differs.